To update or remove one member of a Zoom Phone private directory, a request puts that member's extension ID in the path. Listing members and adding them need no ID in the path and share the collection endpoint. The Zoom plugin in Anthropic's knowledge-work-plugins repository inventories these four Zoom Phone API operations under the Private Directory tag.

```
PATCH  /phone/private_directory/members/{extensionId}   updateAPrivateDirectoryMember
DELETE /phone/private_directory/members/{extensionId}   removeAMemberFromAPrivateDirectory
GET    /phone/private_directory/members                 listPrivateDirectoryMembers
POST   /phone/private_directory/members                 addMembersToAPrivateDirectory
```